OAuth access tokens expire, and Claude Managed Agents (beta) can renew them for an OAuth 2.0 MCP server provided the vault credential includes a `refresh` block. Anthropic must know how to authenticate that refresh call. A public client uses `none`, HTTP Basic authentication with the client secret uses `client_secret_basic`, and a secret placed in the POST body uses `client_secret_post`. The chosen value is set in `refresh.token_endpoint_auth.type` on a credential of type `mcp_oauth`.